**House rules that keep coming up in code review**

A tech lead finds herself leaving the same review comments each week: this file belongs in another folder, that name breaks our convention, we don't do it that way in this framework. Much of the code was drafted with Claude, and she wants Claude to have the rules up front.

Tseha, which is listed in the Claude marketplace, provides what it calls development standards. These are three kinds of information about an organization:

- its coding conventions
- its project structure
- its framework-specific rules

Her three recurring comments match those three categories. Tseha's listing says the standards are delivered directly to Claude so that generated code matches how the team actually builds. She would connect Tseha and sign in, after which, the listing says, Claude pulls the standards automatically during design or front-end work. Among Tseha's tools is `get_standards`.